One federation rule now spans several workspaces at a community theater group, and the developer of its playbill drafter on Amazon EKS wonders whether the container settings must change. The pod signs in to the Claude API through Workload Identity Federation (WIF), which exchanges a Kubernetes-projected token for an Anthropic access token. The Pod spec's `env` block is:

```yaml
env:
  - name: ANTHROPIC_IDENTITY_TOKEN_FILE
    value: /var/run/secrets/anthropic.com/token
  - name: ANTHROPIC_FEDERATION_RULE_ID
    value: fdrl_...
  - name: ANTHROPIC_ORGANIZATION_ID
    value: 00000000-0000-0000-0000-000000000000
  - name: ANTHROPIC_SERVICE_ACCOUNT_ID
    value: svac_...
  - name: ANTHROPIC_WORKSPACE_ID
    value: wrkspc_...
```

The first variable gives the location of the projected token file. The next three hold the rule ID (`fdrl_...`), the organization's UUID and the Anthropic service account ID (`svac_...`). The last, `ANTHROPIC_WORKSPACE_ID`, is required once the rule covers multiple workspaces, so this pod has to set it.